`legal-builder-hub`, the Claude for Legal plugin for installing community skills, includes a license gate and a freshness gate. The license gate applies a policy that depends on deployment context: personal, firm-internal or product-embedding. The freshness gate tracks whether bundled reference content, such as regulations, statutes and procedures, has passed its verification window, and it issues a warning at invocation.